**Why can't I just send the name I want?**

*My Claude Tag Bundle held `acme/api`. That repo is now `acme/api-v1`, a different repo is called `acme/api`, and only the latter should have write access.*

Because the Bundle still stores `acme/api` for the renamed repository, a write access list of `["acme/api"]` returns `repository_renamed`, mapping `acme/api` to `acme/api-v1`. Sending `["acme/api-v1"]` changes nothing. The switch takes two Update Bundle Repositories requests in the Claude Tag API (beta, Claude Enterprise organizations only). The first body grants both repositories:

```json
{"repositories": ["acme/api", "acme/api-v1"]}
```

The second leaves only the repository that took the name:

```json
{"repositories": ["acme/api"]}
```

Between the two requests, the Bundle grants write access to both repositories.